Each checkable claim in a forecast report gets its own entry, with its wording copied exactly and never paraphrased. That verbatim text goes into `claim`, while the 1-2 sentences around it go into `context`, and the name of the section and the claim's kind are noted alongside. The format is set by the claim-extraction prompt of Clinical Trial Forecast, the skill in the anthropics/life-sciences repository that Anthropic publishes on GitHub.